Two people at a logistics startup want fewer second-model consultations in Claude Code. Leo, a developer, simply no longer needs them. Amara, who manages the build machines, wants them gone no matter what launch options or saved settings say.

Both are dealing with the advisor tool, a deprecated Claude Code feature that lets the main model consult a second, typically stronger model. Leo can choose **No advisor** in the `/advisor` picker or run:

```
/advisor off
```

Amara needs the environment variable that disables the tool entirely:

```
CLAUDE_CODE_DISABLE_ADVISOR_TOOL=1
```

With it set, the `/advisor` command becomes unavailable and any configured `advisorModel` setting, the saved advisor choice, is ignored. The `--advisor` launch flag is still accepted but has no effect, so a script containing `claude --advisor opus` gets no advisor on those machines.